Normally Claude acts on a website through Claude in Chrome after you approve that site at a Claude Code prompt. In some sessions, though, the extension may let a browser call through without running its own site-by-site check. That can happen only when a classifier has itself approved that particular call, and only if none of your permission rules deny a site to Claude in Chrome; a deny rule for any site removes the skip. The permission mode with this behavior is auto mode.